The Airmail MCP server, which connects Claude to the Airmail email client on macOS, lists two calendar tools: list_calendars and list_events. Its tool list in the Claude marketplace also names manage_capabilities, start_convo and share_icloud, alongside the tools for messages, account settings and aliases. The marketplace entry gives these tools by name only.